**vidIQ plugin for Claude**

vidIQ is a plugin listed in the Claude plugin marketplace. According to its listing, it draws on live vidIQ creator intelligence for three purposes: researching YouTube and short-form video, analyzing performance, and making stronger content decisions. The intelligence it uses is described as live, and its research scope reaches beyond YouTube to short-form video. The listing offers an "Add to Claude" link.